At a small lending firm, an analyst wires a formula evaluator into an assistant and notices that calculations with exponents often begin with an error and a retry.

The same pattern appears in the Claude Cookbook "Tool evaluation" notebook (September 10, 2025; Python, Anthropic SDK, agent loop set to `claude-sonnet-4-6`), which has agents solve tasks with a tool and then critique it. The sample calculator tool rejected the caret `^` for exponentiation, and the agent had to switch to `**`, as in this input that worked:

```python
(57.95918367346939)**0.5
```

The agent's feedback recommended documenting the supported operators (`**`, `/`, `*`, `+`, `-`) and adding examples of proper syntax to the tool description, the text that tells the model what the tool does. It said this would reduce trial and error. The analyst can apply that advice by listing his evaluator's operators and one worked exponent example in its description.